**Prompt injection risk for computer use agents**

Prompt injection is an attack in which adversarial instructions inside content the model processes try to hijack its behavior. Anthropic's May 2026 article "Best practices for computer and browser use with Claude" warns that the risk grows more serious as computer use agents become more capable and more widely deployed. An agent able to click, type and navigate can be manipulated into real-world actions, including filling out forms, downloading files or navigating to malicious URLs. Anthropic calls robust defenses against these attacks essential for any production deployment.